Splitting conversion credit equally among all touchpoints treats every channel fairly, yet it does not show which ones had more impact. Weighting credit toward the touchpoints nearest the conversion gives a balanced picture that favors recent interactions, at the risk of undervaluing awareness. In the `/performance-report` skill of Anthropic's marketing plugin, the equal split is the linear attribution model and the recency weighting is the time-decay model.